**Where in the Activity Feed is `allowed_user_ids`?**

*It shows up in a sample Security posture query, but none of my stored activities have it. And what dialect are these queries in?*

It isn't in the feed. Names in Anthropic's sample Security posture detection rules fall into three groups. Most are field names from the Compliance API Activity Feed, such as `actor.user_id`. One, `stored_at`, is a label for the time you stored an activity. Any other name is your own list or alias, and `allowed_user_ids` is such a list: the `user_id` values of the people who manage attestations, kept in your SIEM.

As for dialect, there is none. The queries are in no particular query language, so rewrite each one in your SIEM's syntax.